Some quizzes from a chemistry teacher's worksheet generator arrive broken. The app asks Claude for quiz questions as JSON, and the failures look alike in the test results: a zero. The developer opens each failed case by hand to learn whether the reply was declined, cut off partway or simply malformed.

An eval runner built through `/claude-api build-eval` can log all three conditions per case. It can record whether the model refused, whether it hit `max_tokens`, and format adherence. The last one applies when the app's output is structured, as this JSON is; it has no role for a flow that returns free prose.

These are side-channel metrics, recorded beside the quality grade. Once the developer selects them, they are saved as `perf_fields` in `_state.json` and appear as columns in the report's full viewer, where the three kinds of failure can be told apart.